**I'm moving my handler to Anthropic's `computer_toolset_20260801`. Do I still switch on `action` in the input to see what the model wants?**

No, that discriminator is gone. As the README of the Anthropic Computer Use Demo (anthropics/claude-quickstarts) explains, `computer_toolset_20260801` declares one member tool per computer action, and the model calls each action as its own tool. A call has three identifying features:

- `tool_use.name` is the member name, for example `left_click` or `screenshot`.
- The block carries `toolset_name: "computer"`.
- The input holds that action's parameters, with no `action` discriminator.

So a handler reads the action from `tool_use.name`. The `action` parameter belongs to the earlier dated versions, `computer_20241022` through `computer_20251124`, which keep a single `computer` tool.